**One configuration for Macs and Windows PCs**

Luca's architecture firm has designers on Macs and project managers on Windows. He has written a small program that prints the key for the firm's Claude Platform on AWS workspace, so that the key stays out of the configuration, but the program sits at a different location on each operating system.

The helper script method of Claude Desktop on 3P (19.9903.0 or later) covers this. A helper script is a script on each device that prints the key. Luca sets **Credential kind** to **Helper script** and enters the script's absolute path in the **Helper script** field, configuration key `inferenceCredentialHelper`. Because he serves both macOS and Windows devices, he puts the absolute path for Windows devices in the optional **Helper script (Windows)** field, configuration key `inferenceCredentialHelperWindows`. With this method, Claude Desktop finds the models that the workspace offers.